The Checkout.com MCP, listed as the Checkout.com plugin in the Claude marketplace, has eight developer documentation tools. Each one carries the prefix `developer-documentation___`, and the listing gives them as follows:

```
developer-documentation___api_search
developer-documentation___docs_fetch
developer-documentation___docs_search
developer-documentation___get_operation
developer-documentation___get_schema
developer-documentation___guide
developer-documentation___list_operations
developer-documentation___support_search
```

These eight account for most of the plugin's 12 tools. The remaining four use the prefix `payment-actions___`.